**I assumed the isolved connector for Claude was read-only, just for looking up my vacation balance. Is that all it does?**

No, it goes further than that. With the isolved People Cloud connector for Claude, an employee can check time off balances and also submit time off requests, so it is not limited to reading. On the pay side, it shows pay history with full earnings and deduction detail, and it presents withholding in plain language. One condition applies to all of this: the isolved People Cloud listing in the Claude marketplace says that capabilities vary with your organization's isolved configuration and enabled services, so a given employee may not see every one of these functions.